**Can I get Claude Code to stop narrating and just give me the result?**

*Every reply opens with a paragraph about what it's going to do. I only want the outcome, but I don't want sloppier work.*

Try the built-in "Concise" output style, which Claude Code added in version 2.1.237 (August 20, 2026). With it active, Claude puts results first and leaves out the preamble and running narration. The work itself is done just as thoroughly as before; only the way Claude reports it gets shorter. To turn it on, open `/config` and choose Concise under Output style. If you don't see the option, run `claude --version` to check whether your install is 2.1.237 or newer.